**Questions and answers: getting a Claude Code plugin active in a running session**

**Does a newly installed plugin start working immediately?**
It can. For an install done from the `/plugin` interface, Claude Code is able to activate the plugin as part of the install. Read the install summary, which states whether activation happened.

**Is a manual reload always necessary?**
No. Besides activation at install time, Claude Code can reload a plugin by itself when that plugin has a `command` source.

**Can `/reload-plugins`, the command that applies plugin changes, be used outside a terminal session?**
Yes, on Claude Code v2.1.260 or later. The desktop app, the Agent SDK and non-interactive mode with `-p` all lack an interactive terminal, and the command runs in them when it is typed directly into the session.

**Is that reload complete?**
It has one gap. In sessions without an interactive terminal, plugin MCP server changes are not applied, while everything else is.

**Will activating a plugin make the next turn slower or more expensive?**
The answer depends on what the plugin contains. Prompt caching lets the API reuse the unchanged start of each request, and Claude Code never invalidates that cache for a plugin's skills, commands, agents, hooks, monitors or themes. Their content goes after the existing conversation, so the following request is charged for the new content and takes the earlier part from the cache. A plugin made up only of a few skills and a hook, for example, costs just its own appended content. A plugin that provides MCP servers is subject to the cache rules for connecting or removing an MCP server.